MCP connectors are connections that let Claude reach external services and data. In the Claude apps they serve a different purpose from skills, which are task-specific procedures that Claude loads when a request matches. A connector supplies access, and a skill supplies instructions for doing a task. The two can be used together: partner skills are built to work with their partners' MCP connectors, and plugins package skills with connectors.